Generating invoices, compiling reports, following up with leads, updating social media and answering customer inquiries are the kinds of work a small business owner might recall from the last week. Writing down five to ten such repetitive or time-consuming tasks is how Claude Academy's AI Fluency for Small Businesses course begins the search for AI automation candidates. This listing step is the task audit, Part I of the exercise "Mapping automation opportunities".